Should the rows be per project, per tag value, or per combination of the two? A Claude Enterprise developer makes that choice when requesting a beta project report from the Usage and Cost Analytics API. Per-project rows come from `claude_project_id`. Rows per value of a project tag, the key-value label on a claude.ai project, come from `tags.claude_project[cost_code]`, in which only the bracketed tag key changes to match your own and `claude_project` is never altered. Both values go in the `group_by` parameter; in Python, tag-only grouping looks like this:

```python
group_by=["tags.claude_project[cost_code]"]
```